**I'm scripting changes to a private directory in Zoom Phone. How do I add people, and which ID do I need to edit or remove one member?**

You need the member's extension ID. In the Zoom Phone API, one private directory member is addressed at `/phone/private_directory/members/{extensionId}`, where PATCH updates the member (`updateAPrivateDirectoryMember`) and DELETE removes the member (`removeAMemberFromAPrivateDirectory`).

Adding happens on the collection path: `POST /phone/private_directory/members` adds members (`addMembersToAPrivateDirectory`), and GET on that path lists them (`listPrivateDirectoryMembers`). Those four operations make up the Private Directory tag in the Phone endpoint inventory of the Zoom plugin in Anthropic's knowledge-work-plugins repository. Each path follows the base URL `https://api.zoom.us/v2`.